**Creating a new plugin version and listing existing ones in TypeScript**

When an organization plugin needs another version, or when a script must enumerate the versions it already has, the requests go to one path: /v1/organizations/plugins/{plugin_id}/versions. POST there produces a `PluginVersion`, while GET produces a `PluginVersionsPageCursor`. In the Anthropic TypeScript SDK, pass the plugin's ID followed by a params object to `client.organization.plugins.versions.create` for the POST, or to `client.organization.plugins.versions.list` for the GET.

```ts
const newVersion = await client.organization.plugins.versions.create(pluginID, { ...params });
const allVersions = await client.organization.plugins.versions.list(pluginID, { ...params });
```